Handing a Claude API response straight to a JSON parser skips a necessary step. A request with a schema in `output_config.format`, the setting for JSON outputs, can stop short for two reasons: Claude refuses, or the response hits the token limit. A pipeline that summarizes support tickets into structured records would then be parsing a response that ended early. Code avoids that mistake by inspecting the stop reason before it attempts to parse anything.